Type annotations for a synchronous middleware function in the Anthropic Python SDK take two import lines. Such a function, which runs around each HTTP request, accepts the request first and the next handler second, and it hands back a response. The resulting signature is `(request: APIRequest, call_next: CallNext) -> APIResponse[Any]`. Python's `typing` module supplies `Any`, while the SDK names all come directly from `anthropic`: `APIRequest`, `APIResponse` and `CallNext`, plus the `Anthropic` client class.

```python
from typing import Any

from anthropic import Anthropic, APIRequest, APIResponse, CallNext
```